**Q: Since we self-host Claude Managed Agents, nothing from a session goes out to third parties when an agent searches the web, right?**

That assumption is wrong once the `web_search` and `web_fetch` tools are on. A search query can contain text from the session, and that text can reach the search service that your inference provider uses. A fetched URL can likewise carry session text to the site that the agent reads. Hosting the server yourself doesn't change this, as the inference provider is what runs each search and fetch. Weigh this before enabling the tools, which are off by default on a self-hosted server. If queries and URLs have to stay under your control, provide web access through your own MCP server instead.